**Memo: before we move our Managed Agents deployment to a newer Claude model**

To the platform team:

The agent that compiles our weekly market summaries runs on Claude Managed Agents with the model we chose at launch. Three things should be settled ahead of any edit.

**Whether the move is worth testing.** A model that sits a generation or two behind the current one in its tier is a cost finding in itself, because moving up is a cost lever. Our profile should state the model and the `effort` level in use. It should also admit that neither was ever swept against an eval, that is, compared with alternatives on a scored set of our own tasks. The measure for the comparison is cost per completed task.

**What our unset `effort` will do.** We never specified `effort`, so we inherit the default. Default effort is not the same across Claude models, and after the switch our requests could run a level above or a level below where they run today. Please look up the default for both the old and the new model so that we know whether the comparison changes one thing or two.

**What the dynamic workflow starts.** Our agent launches dynamic workflow runs. In Managed Agents, the agent writes the workflow, the workflow starts the agents for that run, and each of those agents consumes tokens. We should read the workflow first and alter the agent or our own code only afterward. That read is billed as a model call, so this memo also requests approval for it.